**`server.extensionFiles.secretName` and the AppRole secret ID**

`server.extensionFiles.secretName` is a value of the server Helm chart for self-hosted Claude Managed Agents. It names a Kubernetes Secret in the server's namespace, and the chart mounts each key of that Secret as a file under `/run/cma-server/extension-files/`. This is how the server receives its HashiCorp Vault AppRole secret ID. For a key named `secret-id`, the `secret_store` settings point to the mounted file:

```yaml
  approle:
    role_id: <role-id>
    secret_id_file: /run/cma-server/extension-files/secret-id
```